**Q: I'm used to old voice assistants, so I talk slowly and leave big gaps. Is that the right way to use Claude's voice mode?**

No, speak the way you normally would. Voice mode is designed to follow natural speech patterns, so slowing down or inserting artificial pauses isn't needed.

Your surroundings matter more. Hands-free mode, the default in which Claude listens continuously, performs best when only one voice is detectable, so begin somewhere quiet. In a loud or crowded place, change to push-to-talk, where you hold a button as you speak and let go when finished.

For a question with several parts, it can help to ask them one by one. And if Claude heads the wrong way, just begin talking; it stops and listens.